Shortcuts like `@daily` have no place in a Claude Managed Agents deployment's cron schedule, and neither do a seconds field, a year field, or the characters L, W, # and ?. These predefined shortcuts and extended syntax forms are unsupported. The format in use has five POSIX fields, as in "0 9 * * 1-5". The restriction is documented for `items.schedule.cron.expression` in the `anthropic_beta_deployments` data source of the Anthropic Terraform provider.